Tomás runs a Model Context Protocol (MCP) server for a museum's catalogue. It asks the client to have an LLM write object captions, and he wants to attach standing instructions about tone rather than repeating them inside every user message.

The `sampling/createMessage` request offers an optional `systemPrompt` string for this. It holds the system prompt that the server wants to use for sampling:

```json
{
  "messages": [
    { "role": "user", "content": { "type": "text", "text": "Caption a bronze oil lamp." } }
  ],
  "systemPrompt": "You write short, neutral museum captions.",
  "maxTokens": 100
}
```

The client has the final say: it MAY modify this prompt or omit it altogether. Tomás should therefore treat `systemPrompt` as a request and not assume it reaches the model unchanged. In protocol version 2026-07-28 sampling is deprecated (SEP-2577) and remains in the specification for at least twelve months.